**If my own code can't read what `claude-opus-5-6` advised, how does the executor still use it on the next request?**

The server handles that. In the advisor tool beta on the Messages API, the executor is the model doing the task and the advisor is the model it consults. A `claude-opus-5-6` advisor produces an encrypted result block:

```json
{
  "type": "advisor_tool_result",
  "tool_use_id": "srvtoolu_abc123",
  "content": {
    "type": "advisor_redacted_result",
    "encrypted_content": "..."
  }
}
```

Your application stores this block with the rest of the assistant's content and includes it, exactly as received, in later requests. When the block comes back, the server decrypts the advice for the executor. You need no decryption step, but you must leave the block unmodified.